`TypeError: object of type 'NoneType' has no len()` appears in the logs of a Python script at a bicycle manufacturer. The script tallies how many attachments and documents each claude.ai design chat contains, and it stops at the first plain-text message.

It reads from the Compliance API's Get chat messages endpoint, where each message lists files and artifacts in three arrays: `files`, `generated_files` and `artifacts`. Any of them can be `null`. Anthropic's example response leaves the `null` ones out, which makes the case easy to overlook. Falling back to an empty list handles a `null` value and an absent key alike:

```python
total = 0
for msg in chat["chat_messages"]:
    for key in ("files", "generated_files", "artifacts"):
        total += len(msg.get(key) or [])
```

The endpoint serves Claude Enterprise organizations only, through a Compliance Access Key that has `read:compliance_user_data`.